Before a Claude Managed Agents session can be served by the MongoDB Atlas cookbook's self-hosted Docker sandbox, the host has to be polling. That means exporting `ANTHROPIC_ENVIRONMENT_ID` (a value like `env_...`) and `ANTHROPIC_ENVIRONMENT_KEY` (`sk-ant-oat...`) and running `./start.sh`; a session aimed at the same environment ID is then created and messaged. Two prerequisites apply: Docker, and an `ant` binary on the PATH, downloaded from the anthropics/anthropic-cli releases on GitHub. Its version, 1.10.0 in the README, must match `ANT_VERSION` in the `Dockerfile`.